**Anthropic's measured results for Claude cost levers**

Anthropic's measured results for cost and intelligence levers on Claude Platform are internal and directional. They are not guarantees. This applies to figures for prompt caching, effort, model choice, output caps and multimodel strategies alike. A number such as about 40% lower cost from running at `low` effort and re-running failures at `high` shows which way a lever pointed in Anthropic's tests. Each lever should be measured on your own workload.